**Q: My understanding is that we'd have to deploy one app for our engineers and a separate one for our knowledge workers. Is that how Claude Cowork and Code are rolled out?**

No, a single deployment serves both groups. Anthropic's on-demand webinar "Deploying Claude Cowork across the Enterprise — with PayPal" stated that the Claude desktop app gives an organization one deployment that covers the whole org. Within that app, the division is "Cowork for knowledge work, Code for engineering." The same webinar stated that Claude Cowork is generally available. If different teams should have different capabilities, admins can use role-based access controls to scope, by group, who gets Cowork and who gets Code.